Each time a new AI model is announced, Sam, a pharmacologist, reads the published scores and still cannot tell whether switching would help with his analyses. He usually tries a random question or two and goes with his impression.

Claude Academy's AI Fluency for Scientists (beta) points out that new models come out often and that their public scores say little about your own work. It teaches a repeatable way to measure progress on the tasks you care about: your own benchmark, which in the course has five tasks. With it, Sam can tell in minutes whether a new model is better at his work. The part called "Set benchmarks for the progress that matters to you" also has him decide in advance what he will do when a model does improve.